**Q: Our endpoint security agent on Windows matches strings in process command lines, but it seems to miss some long shell commands that Claude Code runs. Is there anything an admin can change?**

Yes. On Windows, Claude Code can split a long Bash command into multiple arguments on the Git Bash command line. A security tool that matches text in process command lines can miss text in a split command, for example a string that starts in one argument and ends in the next.

The managed setting `disableWindowsBashCommandSplit` exists for this case. Set it to `true` and Claude Code passes the long command as a single argument. It requires Claude Code v2.1.319 or later. The trade-off is that an unsplit command can be truncated when it is about 7,000 characters or longer, or shorter with many quotes.